The skills facebook-ads, linkedin-ads, pinterest-ads and snapchat-ads are part of Windsor.ai for Social Ads, a plugin in the Claude marketplace. Each is tied to one advertising platform and is used to analyze and manage that platform's ads through Windsor.ai. Despite its name, facebook-ads handles Meta Ads as a whole, covering both Facebook and Instagram ad placements.